When a Windows terminal answers with `'irm' is not recognized as an internal or external command` during a Claude Code install, the open shell is CMD, and the fix is the CMD install command:

```batch
curl -fsSL https://claude.ai/install.cmd -o install.cmd && install.cmd && del install.cmd
```

The reverse case produces `The token '&&' is not a valid statement separator`. There the shell is PowerShell, which takes this line instead:

```powershell
irm https://claude.ai/install.ps1 | iex
```

Each of these lines is the Claude Code native install command for its shell.